**A tag key's value list is full**

The list of values on a tag key in Claude's project tags (beta) can hold only a limited number of active values. Once the list reaches that limit, the way forward is in claude.ai, where an owner is able to archive values. The Admin API signals a full list with status `400` and the error code `too_many_listed_tag_values`.